A nonprofit's development director knows her donors well and has a clear plan for the year's fundraising. What she lacks is someone to turn that plan into working spreadsheets and slides, and she wonders how the labor would divide if she used an AI tool.

Anthropic described the split in its September 9, 2025 announcement of Claude's file creation feature. It said that giving Claude a private computer environment, where it can write code and run programs, transforms Claude "from an advisor into an active collaborator." In Anthropic's words, "You bring the context and strategy; Claude handles the technical implementation behind the scenes." She would supply her knowledge of the donors and her plan, and Claude would build the files. Anthropic also said this showed where it was headed: making sophisticated multi-step work accessible through conversation.